Pull requests at a small fintech company stopped receiving automated reviews on Tuesday, and the engineering manager, Omar, has been asking around to find out who switched something off.

The Claude Compliance API can show him. Its `claude_code_review_config_updated` activity records Claude Code Review configuration being enabled or disabled for an organization.

```
GET /v1/compliance/activities?activity_types[]=claude_code_review_config_updated
```

The required boolean `enabled` says whether code review is now on, and `actor` shows who made the change. Optional fields give the rest of the configuration: `environment_id`, `model`, `per_review_limit_usd`, `repo_monthly_limit_usd_cents`, `review_level`, `show_tips` (tip-style pull-request comments) and `verification_enabled`. An entry with `enabled` set to `false` around Tuesday would explain the silence.